**I used to just paste a huge technical manual and my question into Claude in one go. It works for short files. Should long ones be handled differently?**

Yes. For tasks on long documents, meaning more than 20k tokens, Anthropic suggests having Claude extract word-for-word quotes first and carry out the task only afterward. The answer is then grounded in the actual text, which reduces hallucinations, that is, statements that are wrong or that conflict with the supplied material. A prompt for your manual might end like this:

```text
1. Extract exact quotes from the manual that are most relevant to my question.
2. Use those quotes to answer the question.
```

The order matters: quotes come before the task. This lowers the error rate without bringing it to zero, so critical details still deserve a manual check.